Time-of-usage attribution is the rule that the Claude API's Get Activity Summaries endpoint (`GET /v1/organizations/analytics/summaries`, Claude Enterprise plan, `read:analytics` scope) applies when a request includes `filter[]=rbac_group_id:{id}`. A user matches the filter for a UTC day if they held the RBAC group at any point during that day. The endpoint scopes the whole day series to the matching members and re-aggregates it from member-level activity.